Looking at a thin week ahead, a colorist named Henrik realizes he has not seen several regulars in months, and others must be about ready for their next appointment. He wants to reach them without anything being sent in his name unseen. The `bring-clients-back` component of Beauty Salon CRM by MakeBox, a plugin in the Claude marketplace, addresses both halves. It finds salon clients who are due for their next visit or who have not been in for a long time, and it writes each of them a short message. Those messages go out only after approval. Henrik asks in the chat who is due, reads the drafts, and approves the ones he wants sent. The plugin needs a CRM connected through MakeBox, either MakeBox CRM or his own GoHighLevel.